**Worked example: pricing an eight-person Claude Team plan**

A US design studio wants to move eight people onto the Claude Team plan, Anthropic's paid Claude chat plan built for teams. The plan is currently offered only in certain supported locations, so the studio first confirms that its location is one of them. Headcount is the second check. Team needs at least two members and allows up to 150 seats, so eight people fit. An organization on Team that needs more than 150 seats can upgrade to the Enterprise plan.

Two of the eight are power users with demanding workloads. One organization can combine seat types, so the studio gives those two Premium seats, which have every Standard feature plus significantly more usage. The other six stay on Standard seats.

US prices per member per month:

| Seat | Billed monthly | Billed annually |
|---|---|---|
| Standard | $25 | $20 |
| Premium | $125 | $100 |

With monthly billing, six Standard seats cost 6 × $25 = $150 and two Premium seats cost 2 × $125 = $250, for $400 a month, or $4,800 over twelve months.

With annual billing, the Standard seats come to 6 × $20 = $120 and the Premium seats to 2 × $100 = $200. That is $320 a month, or $3,840 for the year, which is $960 less than twelve monthly bills.

Both totals exclude applicable taxes. Pricing, currency and tax handling differ by region, and Anthropic can change prices and plans at its discretion, so the studio checks claude.ai/upgrade for the current figures in its location before setting the budget.